**Switching Claude Code models for a single session**

To try a different model in one Claude Code session without changing what later sessions start with, the May 28, 2026 release (2.1.153) provided the `s` key in the model picker. An ordinary selection in that picker, which `/model` opens, became the saved default for new sessions, as in the IDE. Because `s` took the place of the old `d` action, a customized binding needed a new name in keybindings.json: `modelPicker:setAsDefault` became `modelPicker:thisSessionOnly`.